`onMicInitialize` and `onMicUninitialized` manage the sender pointer in the Zoom plugin's `VirtualMic` example for the Windows Video SDK. The first callback receives an `IZoomVideoSDKAudioSender*` from the SDK and saves it in the member `m_sender`. The second sets that member back to `nullptr`. The sender is the object whose `send()` method delivers audio to the session.

```cpp
void VirtualMic::onMicInitialize(IZoomVideoSDKAudioSender* sender) {
    std::cout << "VirtualMic initialized" << std::endl;
    m_sender = sender;
}

void VirtualMic::onMicUninitialized() {
    std::cout << "VirtualMic uninitialized" << std::endl;
    m_sender = nullptr;
}
```